**Rust in the `/claude-api` skill**

The `/claude-api` skill in Claude Code gained Rust support in version 2.1.352, released December 17, 2026. With that addition, Claude began using the Anthropic SDK for Rust when working in Rust projects, in place of suggesting cURL as it had done before.

```
/claude-api
```